Keeping users on organization-provisioned plugin marketplaces in a third-party (3P) Claude Desktop deployment comes down to one key. Before 2026-09-29, it only stopped people from adding marketplaces. Version v2.16120.0 widened the effect: any marketplace the organization did not provision disappears from view, the app refuses to install or update from it, and Cowork and Code sessions receive the instruction not to load its plugins. Administrators get this by setting `userPluginMarketplacesEnabled` to `false`.